**Browser tool use blocks in the Claude beta Messages API**

`BetaBrowserListTabsToolUseBlock`, `BetaBrowserMiddleClickToolUseBlock`, `BetaBrowserMouseMoveToolUseBlock`, `BetaBrowserNavigateToolUseBlock`, `BetaBrowserNewTabToolUseBlock` and `BetaBrowserReadConsoleToolUseBlock` are objects in the Claude API's beta Messages reference (`/v1/messages`). Each one represents a call to a browser tool, and all are laid out alike. `type` is `"tool_use"`, which is also its default. `id` is a string matching `^[a-zA-Z0-9_-]+$`. `input` is specific to the tool, `name` identifies the tool, `toolset_name` is `"browser"`, and `caller` is optional.

```json
{
  "type": "tool_use",
  "id": "example_id_1",
  "input": {},
  "name": "new_tab",
  "toolset_name": "browser"
}
```